**Can I send Claude a photo through the API and ask something about it, or is it text only?**

You can send a photo. Claude models support image inputs in the Claude API, so a single request can carry both an image and a text prompt about that image. The picture travels as an image block in the user message, and your instruction travels as a text block beside it.

The tasks can be descriptive or creative. In a Claude Cookbook tutorial published March 3, 2024, `claude-opus-5-5` received a JPEG of a sunset with the prompt "Write a sonnet based on this image" and wrote a sonnet titled "Lighthouse at Dusk." Given a photo and "Describe this image in two sentences," the same model identified the Inca citadel of Machu Picchu in Peru.